**The descriptions on my workflow phases get chopped off mid-sentence. Which config option turns that off?**

None exists. For dynamic workflows in Claude Managed Agents (beta), the server cuts run and phase names to 64 characters and their descriptions to 256. Like every other workflow limit, including those on threads, run lifetime and open runs per session, these lengths are server-set and not configurable.

The practical fix is to have names and descriptions fit within those lengths, with the distinguishing words first. Keep in mind too that the published numbers are not the complete set: the server also limits workflows in other ways, so staying inside the known figures doesn't rule out hitting a limit.